While her agent waited on slow tool calls, Amara wanted it to keep working and answer messages, so she switched that behavior on. Later she deleted the setting from her Terraform file to undo it, and the behavior stayed on.

The setting is `async_tools`, an optional argument of the `anthropic_beta_deployment` resource in the Anthropic Terraform provider. It controls whether the agent can keep working and respond to messages while its tool calls run, and it applies to each session created from the deployment. A new deployment defaults to `disabled`.

Removing the attribute keeps the current value, which explains what Amara saw. To turn async tools off, she must put the attribute back and set it to `disabled`. Turning it on has its own condition: with `enabled`, the request gets a 400 if a model that the agent can use does not support async tools.